**Runbook: handling output that no typed prompt directly caused (Claude Agent SDK for TypeScript)**

A long-lived host receives events that do not follow a fresh user prompt: background tasks finish, sessions resume, and the host injects messages of its own. This runbook places each one.

**After reconnecting to a running process.** Send `initialize` again and read what follows. Version 0.3.239 made a repeated `initialize` trigger a `background_tasks_changed` snapshot of the live background tasks, so a reconnecting host sees work that is still in progress.

**Before displaying those tasks.** Leave entries marked `ambient` out of activity indicators. Version 0.3.247 added this optional flag to identify housekeeping tasks, and it can appear on `task_started`, `task_notification` and `background_tasks_changed` task entries.

**When a backgrounded MCP (Model Context Protocol) tool call completes.** Look for `resource_links` on the `task_notification`. Version 0.3.257 added the optional field for auto-backgrounded MCP tool calls that completed, and it lists the files that the call returned by reference. Use `tool_use_id` to attach the files to the original call.

**When Claude Code starts a turn itself, as on a resume.** Read `user_message_uuid` and `user_message_uuids` on the first reply and on the result. Version 0.3.265 added them to such turns, where they name the messages you sent that the turn picked up mid-turn.

**When the host sends a synthetic message.** Send it with both `isSynthetic: true` and a `uuid`. Version 0.3.265 added the same two fields to the first reply and the result of the synthetic turn, naming the message that started it. The addition covers messages sent with both properties.